**Q: I'm fairly new to all this. Am I right that the Claude Cookbooks expect me to already know some programming and how an API works?**

Yes. The cookbook-audit skill in anthropics/claude-cookbooks, which sets out how Anthropic Cookbook notebooks are reviewed, says that cookbooks are not pure tutorials. They assume that users already have basic technical skills and familiarity with the API. To make that assumption visible, the skill says cookbooks state their prerequisites clearly, so you can check what a notebook expects before you begin. When you need to learn more about a topic, the cookbooks direct you to the Academy. If a notebook's listed prerequisites include something you haven't met yet, that is where the skill says users are pointed.